**Q: I've been using `setPlatformSettings` for everything in TRES. That's also the call for simply turning a chain on or off, isn't it?**

It isn't. The tres-settings-management skill in the TRES Finance plugin says to use the `setPlatformCollectionStatus` mutation, not `setPlatformSettings`, for simple enabling and disabling of platforms. The mutation takes a `platformCollectionStatuses` list, with a `platform` and an `enabled` value in each entry, and returns `success`. Bulk operations are supported, so several platforms can be changed in one call. This example enables Arbitrum and disables Polygon together:

```graphql
mutation {
  setPlatformCollectionStatus(
    platformCollectionStatuses: [
      { platform: ARBITRUM, enabled: true }
      { platform: POLYGON, enabled: false }
    ]
  ) {
    success
  }
}
```